**Q: My Claude Code install is a few months old and I never touch it. Is that fine for working against Claude in Amazon Bedrock, or do I need a particular version?**

Upgrade it. When you use Claude Code with Claude in Amazon Bedrock, the offering that serves Claude through the Messages API on the `bedrock-mantle` endpoint, the version to run is the latest one. A single command brings your installation up to date:

```bash
claude update
```

Run it before you start using that older Claude Code install with Claude in Amazon Bedrock.